# What ends a preview when nothing says "stop"

Among the events on a Claude Managed Agents stream, the two that carry previews stand apart. `event_start` and `event_delta` belong to event deltas, a beta feature (`managed-agents-2026-04-01` header) for displaying a reply during generation. Their names lack the `{domain}.{action}` shape that persisted events such as `session.status_running` have.

There is also no third event to pair with `event_start`. The format departs on purpose from Messages API streaming: the previewed event has no stop event, its content blocks have no start or stop events, and the delta type is `content_delta` where the Messages API has `content_block_delta`. An accumulator written for the Messages API must be changed before it works here.

The ending comes from the events around the preview. A turn begins with one `session.status_running`, and in a turn that completes normally each model request then runs as follows:

1. `span.model_request_start`
2. `event_start`
3. the `event_delta` events
4. the buffered `agent.message`
5. `span.model_request_end`

Other buffered events on the connection can fall between these. Step 4 is the ordinary ending: the complete message replaces the preview.

Step 5 is the dependable one. If the turn hits an error or is interrupted, the buffered message might never be delivered, yet `span.model_request_end` still is. A client that sees it should close whatever preview remains unreconciled, as that preview will get no further deltas. Reconciliation thus happens once per model request, so a turn with three requests passes through this check three times.